An engineering manager at a logistics company has read several opinion pieces about AI agents that run on their own, and she is tired of abstract talk. She wants to see how a team that ships such systems actually built them. "Mastering Async Agents: Production Insights from Cognition Labs" fits that need. It is an on-demand webinar presented jointly by Cognition and Anthropic, and it is described as a technical deep dive into async agents, meaning agents that work independently on complex tasks. The session goes beyond theory to show real implementations, architectural decisions and practical learnings from building production async agent systems. Its featured speakers are Jeremy Hadfield, Applied AI at Anthropic, and Walden Yan, co-founder at Cognition. The webinar is listed among the resources on claude.com.